A print shop's admin dashboard has a column showing which model each saved assistant uses. The developer sent a short text value when saving the quote-writing assistant, yet the column displays a nested structure with settings that nobody typed.

This is how Claude Managed Agents (beta, header `managed-agents-2026-04-01`) reports a new agent. The `model` field accepts a plain ID string, but the create response expands it into an object and fills in defaults for the fields left out, such as `effort`. For an agent created with `model="claude-opus-5-6"` in the Python SDK, the response holds:

```json
{
  "id": "claude-opus-5-6",
  "effort": { "type": "medium" },
  "speed": "standard"
}
```

The dashboard should read the `id` inside that object, and it can show the `medium` effort level and `standard` speed beside it. To pick a level instead of taking the default, send an object such as `{"id": "claude-opus-5-6", "effort": "high"}`.